The Anthropic Terraform provider, which manages an Anthropic organization and Claude Managed Agents resources as code, is in public beta. Its README calls it "beta pre-release software" and says it is provided under the user's agreement with Anthropic, such as the Commercial Terms of Service, and the Beta Services section of the Service Specific Terms. The README also warns that, as development continues, there may be breaking changes that require updates to a configuration.